**Which options restrict where Claude's browser agent can navigate and where it can upload files from?**

The browser toolset class, in beta in Claude's Python and TypeScript SDKs, has a constructor option for each.

`url_policy` (`urlPolicy` in TypeScript) holds the URL policy you write. The SDK invokes it ahead of every `navigate` call that goes to a URL. It covers `navigate` only, so clicked links and redirects fall outside it.

`file_policy` (`filePolicy` in TypeScript) sets the upload roots and the exposure of download paths.

With your own driver class `MyBrowser` and your `backend`, passing a policy in Python looks like this:

```python
MyBrowser(backend, url_policy=url_policy)
```

The computer toolset class takes neither option.